The maintainer of an open-source chat-widget library is filling in a compatibility table. Contributors run Claude through different clouds, and the maintainer has marked the "show Claude's reasoning" row as experimental everywhere except Anthropic's own endpoint, just to be safe.

That row can be upgraded. Thinking blocks, the response blocks that hold Claude's reasoning text and encrypted signature, have stable status on all of these:

- Claude API
- Amazon Bedrock
- Amazon Bedrock (bedrock-runtime)
- Claude Platform on AWS
- Claude Models on Google Cloud (Anthropic managed)
- Claude Models on Google Cloud (Google managed)
- Microsoft Foundry

The table also has a column for zero data retention (ZDR). Thinking blocks are eligible for it, but the entry needs a footnote: restrictions apply to Covered Models. A plain check mark without that note would overstate the eligibility.